The board of a medical supplies distributor meets on Thursday, and Amara, the chief of staff, usually spends the evening before it copying numbers into slides and nudging charts into place.

Claude's PowerPoint Skill (`pptx`) fits her need. As the Claude Cookbook notebook "Claude Skills for financial applications" (October 15, 2025) describes it, the Skill generates professional presentations with multiple slides, charts and formatted text, suited to board meetings or investor updates. Her developer sends a beta request with the Anthropic Python SDK (2.0.0 or later):

```python
response = client.beta.messages.create(
    model="claude-sonnet-5-5",
    max_tokens=4096,
    container={"skills": [{"type": "anthropic", "skill_id": "pptx", "version": "latest"}]},
    tools=[{"type": "code_execution_20250825", "name": "code_execution"}],
    messages=[{"role": "user", "content": prompt}],
    betas=["code-execution-2025-08-25", "files-api-2025-04-14", "skills-2025-10-02"],
)
```

Here `prompt` holds Amara's description of the deck, covering performance highlights, year-over-year comparisons, profitability trends and key takeaways.